**List RBAC Role Permissions: the 200 response**

List RBAC Role Permissions, a Claude API endpoint for Claude Enterprise organizations only, answers a successful call with HTTP 200 and a JSON object. The object has three top-level fields. `data` is the array of permissions that the RBAC (role-based access control) Role grants, `has_more` is a boolean, and `next_page` is a string or null.

```json
{
  "data": [
    {
      "action": "use",
      "resource": {
        "organization_id": "3c4f5e6d-7a8b-49c0-9d1e-2f3a4b5c6d7e",
        "type": "organization"
      },
      "type": "rbac_role_permission"
    }
  ],
  "has_more": true,
  "next_page": "eyJjdXJzb3IiOiAicmJhY19yb2xlXzAxIn0"
}
```